**Q: We want our support bot on the Claude API to look things up and take actions. Where does the planning start, before any code?**

Begin with an inventory: list every external tool or API that the prompt should use. Claude takes actions and retrieves information dynamically through client-side tool use. In that arrangement, you describe tools to Claude, Claude signals which one to use and with what arguments, and your application does the work.

Anthropic's customer support agent guide keeps the list short. Its car insurance chatbot, which runs on `claude-opus-5-6`, starts with one tool, `get_quote`, for calculating a quote. Fixed material such as coverage descriptions stays in the prompt as static content, while the quote depends on each customer's vehicle and driver details and comes from the tool.